# Troubleshooting: the sandbox lookup is empty, but the session's code may still be running

**Applies to:** self-hosted Claude Managed Agents on Kubernetes.

**Symptom.** You try to stop the sandbox of a session that has ended, and the lookup by session ID returns nothing even though the ID and namespace are right.

**Cause.** The dispatcher, the component that starts sandboxes on Kubernetes, deletes a session's sandbox minutes after the session ends. The pod can linger in `Terminating`, and on a `Ready` node its code can run for as long as 6 minutes in that state. Deleting the pod again does not reliably shorten the wait, and `--force` merely hides the pod.

**Fix.** Since `/workspace` can go with the pod, decide about copying the session's files first. Then list the sandbox pods with their nodes:

```bash
kubectl -n cma get pods -l anthropic.com/role=sandbox -o wide
```

For every `Terminating` pod, print the session that it belongs to:

```bash
kubectl -n cma logs cma-sandbox-x7k2p -c fetch | grep "assigned session"
```

With no output, retry with `--previous` placed after `fetch`. A pod that still reveals no ID counts as your session's.

Kill the processes in each pod of your session:

```bash
kubectl -n cma exec cma-sandbox-x7k2p -c worker -- \
  /bin/sh -c 'kill -KILL -1'
```

Check the pod name carefully, because running this in a different session's pod ends that session's work.

**Verify.** Run the listing again and look at the status. The name alone proves nothing, as a new pod can reuse it; what matters is that `Terminating` is gone.

**Finish.** Force-stop the session's work item, its entry in the environment's queue. If the pod remains `Terminating`, decide whether to power off its node. Revoke and replace the credentials that the sandbox could read as the last step.